**This one has me stumped. Claude Code gets an HTML `403 Forbidden` from our LLM gateway's URL, my quick curl test passes, and the gateway team sees nothing in their logs. How can all three be true?**

The request never arrived at the gateway. A web application firewall or reverse proxy sitting in front of it inspected the request body and blocked it, which accounts for both the HTML `403` and the empty gateway logs.

Curl gets through because of what it sends. Real Claude Code prompts carry XML-style tags and source code, and that content matches cross-site-scripting rules applied to request bodies. A short curl test doesn't trip those rules. Ask whoever runs the firewall to exempt the gateway's `/v1/messages` path from request-body inspection.